Even if a search over an application's tools is slow, the application can't tell Claude that the call is still running and deliver the matches afterward. It has to wait until the tool is done and then send one `tool_result` that ends the call, with nothing in it except the reference blocks. This limit of async tools on the Claude Messages API applies to any call whose result has `tool_reference` blocks, as in custom tool search.